When a reporting, finance, or security tool has to pull Claude for Government data by script, with no person signing in, the credential to give it is an admin API key. The tool can then read audit events, usage reports, or both, but it can't change anything, because these keys grant read access only. A key made in an organization's admin portal covers the data of that organization and no other.